**We deploy to Microsoft Foundry, Google Cloud, and Bedrock. How many different Claude Haiku 5.5 identifiers do I have to keep in config?**

Three strings cover every platform, and two of them are for Amazon Bedrock.

```
claude-haiku-5-5
anthropic.claude-haiku-5-5
global.anthropic.claude-haiku-5-5
```

The plain `claude-haiku-5-5` is what Microsoft Foundry expects. It is also the ID on Claude Models on Google Cloud, whether Google managed or Anthropic managed, on the Claude API, and on Claude Platform on AWS.

Amazon Bedrock takes `anthropic.claude-haiku-5-5`, while Amazon Bedrock (bedrock-runtime) takes `global.anthropic.claude-haiku-5-5`. Check which of the two Bedrock options your deployment uses before picking the string, and keep in mind that Claude Platform on AWS uses the unprefixed ID.